**`CLAUDE_CODE_DISABLE_EARLY_KEY_GUARD`**

`CLAUDE_CODE_DISABLE_EARLY_KEY_GUARD` turns off a keyboard wait in Claude Code when set to `1`. The wait occurs when a mod's pane fills the terminal and a prompt asks you a question over it: the prompt ignores most keys until you pause typing. Screen reader mode is exempt from that wait. This environment variable is ignored in project and local settings, and it requires Claude Code v2.1.334 or later.

```bash
export CLAUDE_CODE_DISABLE_EARLY_KEY_GUARD="1"
claude
```